**A colleague told me Enterprise plans had Claude's code-finding feature switched on by default the same day Team plans got it, back in December 2026. Did I miss that?**

Your colleague has the dates mixed up. Anthropic's December 18, 2026 changelog made having Claude find two-step verification codes generally available on Team plans, where it was on by default. For Enterprise plans, the same changelog gave a later date: the feature was scheduled to turn on by default on January 19, 2027. The feature lets Claude, during a browser task, find a code that a site requests in a connected app such as email and fill it in once the user gives their OK.